Six script tags bring Zoom Meeting SDK Web Client View, the full-page Zoom meeting interface, into a page by CDN as an alternative to npm. Five of them point into `https://source.zoom.us/{VERSION}/lib/vendor/` and load `react.min.js`, `react-dom.min.js`, `redux.min.js`, `redux-thunk.min.js` and `lodash.min.js`. The sixth follows those vendor files and sits directly under the domain, outside the vendor folder: `https://source.zoom.us/zoom-meeting-{VERSION}.min.js`.